`claude plugin validate`, run from a Claude Code marketplace directory, doesn't look inside plugins that the marketplace lists in other directories. It leaves their skill, agent, and command files unopened, along with the MCP server files that those plugins bundle. To find errors in any of these files, validate each plugin directory in a run of its own:

```bash
claude plugin validate plugins/formatter
```